**What options does `transcripts_storage` accept on an `anthropic_beta_workspace`?**

In the Anthropic Terraform provider, which is in public beta, the `inference_data_privacy.transcripts_storage` attribute of `anthropic_beta_workspace` has three optional nested attributes: `external`, `internal` and `none`. The attribute controls where copies of the workspace's transcripts and its cases go, cases being Anthropic's safety findings about those transcripts.

With `external`, the copies go to the External Storage named by `external_storage_id` once the attach takes effect. With `internal`, there is no External Storage, so no copies are made. The schema also lists `none` as a third nested attribute. If you leave `transcripts_storage` out, a new workspace gets `internal` and an existing workspace keeps the value it already has.